**To save money I'd like a smaller model advising my strongest one in Managed Agents. Allowed? What about the same tier on both sides?**

The first isn't allowed, and the second is. An advisor in Claude Managed Agents (beta) is a model that the session's primary thread consults mid-turn, and two rules constrain the choice. The advisor model must meet a minimum capability level, and the agent's own model must not be more capable than its advisor. Models of equal capability can pair. A valid arrangement is a `claude-sonnet-5` agent with a `claude-opus-5-6` advisor. For other combinations, valid pairings follow the model compatibility table of the advisor tool, the Messages API server tool. Amazon Bedrock doesn't offer advisor models.